Priya, a backend developer, moved her Claude Code sessions from Opus 4.7 to Opus 5.6. She planned to copy her old reasoning setting across by name, assuming the same word meant the same amount of thinking on both models.

The setting is Claude Code's effort level, which controls how much the model reasons on each step. Each level trades token spend against capability. The scale is calibrated per model, so `high` on Opus 4.7 and `high` on Opus 5.6 do not represent the same underlying value.

The two models also start from different defaults: `xhigh` on Opus 4.7 and `medium` on Opus 5.5 and later. Because the default suits most coding tasks, Priya can begin there on Opus 5.6 and run `/effort` only when she wants a different balance of spend and capability.